Consider a gateway that forwards Claude API requests for many end customers under one organization. From October 20, 2026, its operator could tell Anthropic which end customer each request belonged to, so that a safety enforcement action could fall on one customer and not on the whole organization. Platforms and API resellers got the same option. The feature was user profiles, with `/v1/user_profiles` endpoints that both the `ant` CLI and the SDK supported.